An architecture firm has published its own drawing-review plugin, and a developer wants his deployment script to give it to the design team in Slack. He knows what the team calls it, but the script needs an identifier.

Adding a plugin to a Claude Tag Bundle, which gives Claude tools in the Slack channels and workspaces it is attached to, takes the plugin's ID. That ID begins with `plugin_`. Because the firm published this plugin itself, he lists plugins with the Plugins API, filters by `owner_type=organization`, and takes the plugin's `id`. His Enterprise Admin API key needs the `read:plugins` scope for the lookup.

The ID then goes into the Bundle's list through the Claude Tag API, a beta for Claude Enterprise organizations only. That API has conditions for adding plugins, and it refuses any plugin that fails to meet them.